**The private channel boundary in Claude Tag**

The boundary of a private channel applies to Claude Tag the way it applies to people. Only the channel's members can have Claude read or act in it. From any other channel, or from a direct message (DM), Claude behaves as if the private channel does not exist, and the same goes for the tools connected to that channel and for its memory. A request made elsewhere in the workspace therefore does not draw on the private channel.